`aws configure sso` creates an AWS CLI profile, a saved set of sign-in settings, that you can use for Claude in Amazon Bedrock.

```bash
aws configure sso
```

It asks for a session name (any short name, such as `my-sso`), the IAM Identity Center start URL, the Region hosting IAM Identity Center, and the registration scopes, where you enter `sso:account:access`. You then sign in through the browser and pick your account and role. For the last settings, enter `us-east-1` as the profile's Region, `json` as the output format and `default` as the profile name. The CLI uses the default profile when a command names none.